**Q: Four of us are going to work on one document in Claude Docs. Who owns it, and how will we tell our edits apart from Claude's?**

The person who creates the doc is its owner. Anyone the owner shares it with can view, comment on, or edit it. So if you ask Claude for the doc, you own it, and your three colleagues get access once you share it with them.

Attribution handles the second part. Claude Docs attributes every change to whoever made it, whether that's a person or Claude. A paragraph your teammate typed is credited to that teammate, and a section Claude rewrote is credited to Claude.